Quick answers and long, careful analysis are both things quantitative researchers ask for while exploring and backtesting signals. They often have several sessions going in parallel as they make these requests. The tool in those sessions is Claude Code, and the practice is reported in "The AI Investment Firm", a guide that Anthropic published.